Get Activity Summaries, a beta Claude API endpoint, can be called from the shell with curl. The request below asks for daily summaries beginning on 2026-09-01. The key in `$ANTHROPIC_API_KEY` must have the `read:analytics` scope, and the organization must be on a Claude Enterprise plan. The `anthropic-version` header shown is optional for this endpoint.

```bash
curl -G https://api.anthropic.com/v1/organizations/analytics/summaries \
    -H 'anthropic-version: 2026-10-21' \
    -H "Authorization: Bearer $ANTHROPIC_API_KEY" \
    -d 'starting_date=2026-09-01'
```